A team preparing a constrained product at Specialized Access under the Cyber Verification Program can check its plans against seven headings. Four concern ongoing operation: separation of customer data, vulnerability management, logging and monitoring for misuse, and a fallback for suspended model access. The other three are a penetration test ahead of general availability, a threat model in writing, and a formal productization review together with any extra written requirements from Anthropic. These headings form the access tier summary of the Anthropic Cyber Defender Program Requirements, version 1.0, effective November 16, 2026. Being a summary, the list does not replace the detailed requirements, which continue to apply in full.